Every time a colleague asks for her monitoring bridge, Hannah emails a server file along with setup notes. What she built is a Claude Code channel, an MCP server that pushes alerts into a Claude Code session so Claude can act on them. To make it installable and shareable, she should wrap it in a plugin and publish that plugin to a marketplace. Colleagues then install it with `/plugin install` and enable it per session with `--channels plugin:<name>@<marketplace>`.

Publishing does not approve it. A channel in her own marketplace is not on the approved allowlist, so it still needs `--dangerously-load-development-channels` to run, unless an admin includes the plugin in the organization's `allowedChannelPlugins` list. Channels are in research preview, and Team and Enterprise organizations must explicitly enable them before use.